Whether a Windows PC is Microsoft Entra joined or Entra registered matters when Claude Desktop on 3P signs users in through Web Account Manager (WAM), the Windows component that brokers Entra ID sign-ins. WAM ships with Windows 10 and later, yet the device still has to meet the preparation requirements for brokered sign-in. Confirming that the machine is in one of those two states, joined or registered, is the Windows troubleshooting step for the error "The OS identity broker is unavailable".